**My understanding is that Claude Code on the Team plan requires a premium seat. Do I have that right?**

No. In its January 28, 2026 update to the Claude Team plan, Anthropic stated that Claude Code is included with every seat. The plan has two seat types, standard and premium, so people on standard seats get Claude Code as well. The stated difference between the seat types lies in price and in usage, with premium seats including five times the usage of standard seats. Anthropic also framed Claude Code as useful beyond engineering roles, giving two examples of users: a developer shipping features and a product manager automating workflows.